**Worked example: checking a draft Financials section**

Suppose an analyst is reviewing pages 21-24 of a draft initiation report built from report-template.md, the template of the initiating-coverage skill in the equity-research plugin of Anthropic's anthropics/financial-services repository. The template marks these Financials pages as a critical section.

The reviewer starts with the two must-have charts. Revenue by product or segment is present as a stacked area chart, as required. Revenue by geography appears as a pie chart, so it gets redrawn as a stacked bar chart, the type the template specifies.

Next comes the remaining list. The draft has an annotated line for the revenue growth trajectory, a line for gross margin evolution, and a waterfall for operating margin progression, which is acceptable because the template allows a waterfall or a line there. Free cash flow uses the bar and line combo the template names, and the multi-panel dashboard of key operating metrics is in place. The scenario comparison is missing, so a grouped bar chart of the Bear, Base and Bull cases is added.

Styling is the third pass. The guidelines want a consistent scheme of 3-5 brand colors, a professional font such as Arial or Calibri, clear labels and legends on every chart, and a source citation at the bottom of each. The gross margin chart has no source line, and one is added.

Layout comes last. The metrics dashboard sits alone on a page, which breaks the rule against orphaned sections: no single chart or table on its own page, and no section header left alone. The reviewer merges it with the neighboring text, just as the template says a "Financial Snapshot" should not stand on a page by itself.